**Can a direct request on any model call a private MCP server?**

A developer who sends message requests from application code, and whose Model Context Protocol (MCP) server lives on a private network, does not have to choose a particular model to reach it. All models are covered. The pairing that makes this possible is MCP tunnels on Claude Platform with the Messages API of the Claude API. It is offered as a research preview, and the transport depends on Cloudflare, which makes no availability commitment for it.